**Q: I'm a second-year grad student trying to pick a thesis project. My impression is that the scientific-problem-selection skill in Anthropic's Bio-Research plugin was aimed mainly at people like me. Is that accurate, and where should I start?**

A: Your impression is accurate: graduate students are named as the skill's primary audience. It suggests they use it when choosing thesis projects, for qualifying exams and for committee meetings. The recommended focus is Skills 1-3, which cover ideation, risk and impact, plus Skill 9, which covers the complete workflow. For comprehensive planning, the suggested timeline is 2-4 weeks.